**Q: So Presien basically put a Claude chatbot in front of its site data?**

A: Its CEO says otherwise. Mark Richards, CEO of Presien, described the company's adoption of Claude this way: "Not as a chatbot layer sitting on top of our data, but as the reasoning engine at the heart of our intelligence platform." That platform is /loop, which reasons over live data from construction and mining worksites around the clock. Safety managers can query /loop directly, but it also reviews events continuously as they happen. Richards said what led Presien to Claude was the earlier state of safety work, which was manual and reactive.